A person who uses Claude mainly on a phone has to switch apps to get a copy of their chat history and user information, because Claude for iOS and Claude for Android can't start an export. On the web app or in Claude Desktop, an individual user opens Settings, goes to Privacy, and clicks "Export data" to begin the request.